**Q: I inherited a self-hosted Claude Managed Agents 0.20.0 deployment with `mcp.max_result_bytes` set to `102400`. What's it for, and can I delete it?**

That value keeps the old 100 KiB limit on a stored MCP result. It's set when upgrading from 0.16.0 or earlier with agents that use MCP servers, and it protects a rollback: after you roll back, a larger result can end its session permanently.

Remove the setting when two conditions are both true. You're sure that you'll keep 0.20.0, and your servers have enough memory for results of up to 8 MiB. If a rollback is still possible, leave it at `102400`.